**`docker` and `file` permission prompts in Claude Code 2.1.214**

`docker` commands, including the Podman `docker` shim, began to trigger permission prompts in Claude Code 2.1.214 (July 18, 2026) when they carried daemon-redirect flags: `--url`, `--connection`, `--identity`, or Podman's remote mode. Such commands had previously run without a prompt. `file` commands changed in the same release: using `-m`/`--magic-file` or `-f`/`--files-from` required permission instead of being auto-allowed as read-only.